The `checkout` object belongs to the `github_repository` resource, which mounts a GitHub repo in a Claude Managed Agents session (beta `managed-agents-2026-04-01`). It picks the branch through two keys: `type`, set to `"branch"`, and `name`, set to the branch name. The resource is an item in the `resources` array of `POST /v1/sessions`.

```json
{
  "type": "github_repository",
  "url": "https://github.com/owner/repo",
  "mount_path": "/workspace/repo",
  "authorization_token": "ghp_...",
  "checkout": { "type": "branch", "name": "feature-branch" }
}
```